**`ref` syntax checks versus branch lookup**

`ref`, the optional branch name or full 40-character commit SHA sent to the Plugins API's `validate_repository` endpoint (Claude Enterprise only), passes through two stages. First comes syntax: an empty value, more than 255 characters, a `..` sequence, or any character outside ASCII letters, digits, `.`, `_`, `-`, `+`, and `/` returns `400`. Then comes the lookup. If the value is well-formed but the repository has no such branch, the request still succeeds, and the report carries `valid: false` with a `manifest_error` stating that the branch was not found.